Connecting a Claude Managed Agents agent on Amazon Bedrock to an MCP server with the Anthropic Terraform provider takes two entries. The server needs an `mcp_toolset` in `tools` that references it, since a server with no such reference is rejected. It also needs its own entry, under a name unique within the array, in a list capped at 20 servers. That list is the `mcp_servers` argument of the `anthropic_beta_bedrock_agent` resource.